**Does any EFS role see beyond its own prefixes? I spotted a multipart upload permission on `maintenance` that looks bucket-wide.**

You read it correctly. The `maintenance` IAM role in Enterprise Frontier Safeguards (EFS, in beta) customer-owned storage on Amazon S3 can list unfinished multipart uploads anywhere in the bucket. It also reads the bucket's configuration.

Its object access is tied to prefixes. It reads and writes objects under `slab/`, `media/` and `slab-manifest/`, and can add delete markers to them. It reads the inventory reports under `inventory/`, and it lists all four of those prefixes. The same permissions apply to the matching prefixes under `safeguards-data/`. At no point does `maintenance` remove an object version.